**Does "All generally available" include computer use?**

*I assumed both bulk options on a Claude Enterprise custom role would let Claude see the screen and operate apps. Is that right?*

Not quite. Computer use, a beta capability that lets Claude see the screen and use the apps the user allows, is included in custom roles set to "All capabilities."

Roles set to "All generally available" don't include it, with one exception: they get computer use if they're left selected at the moment you turn computer use on. Check the selected roles during that step if you want to keep it away from them. Computer use is also rolling out to organizations gradually.